**Running a Claude Security scan by name from the shell**

A user who wants to run a Claude Security scan by name from their shell uses a command called `claude-security`, which gets written to the `~/.local/bin` directory. The Claude Security plugin for Claude Code, the in-session version of Anthropic's hosted product for vulnerability detection and patching, includes a skill that puts the command there. That skill is named `install-cli`, and it ships with the plugin in the anthropics/claude-plugins-official repository on GitHub.